A scientist at a biotech startup has spotted one unpublished manuscript on a drug target his team studies. He wants to know whom to email about a collaboration, who paid for the work, what license it carries and whether a journal version exists.

All of those details come from one tool in Claude's bioRxiv connector, which accesses the bioRxiv and medRxiv preprint servers. The `get_preprint` tool retrieves comprehensive metadata for a specific preprint: the full abstract, the corresponding author's contact information, funding details, license information, the PDF URL, and whether the preprint has been published in a peer-reviewed journal. With the connector set up, he asks Claude for the full details of that preprint. The publication status deserves attention, since a preprint has only been screened for plagiarism and non-scientific content and is not itself peer-reviewed.